Kwame maintains a Flutter app that a real estate agency uses for live video walkthroughs. His mute and camera icons flip the moment someone taps them, and nothing else ever updates them. He wonders whether that is good enough.

The Zoom plugin in the anthropics/knowledge-work-plugins repository advises otherwise for Zoom Video SDK Flutter apps. Its guidance reads: "On `onUserVideoStatusChanged` and `onUserAudioStatusChanged`, update UI state from events (avoid optimistic-only state)."

Optimistic state is interface state set on the assumption that an action succeeded, before anything confirms it. Optimistic-only state never gets corrected by what the SDK reports. Kwame changes his handlers so that `onUserVideoStatusChanged` updates the camera indicator and `onUserAudioStatusChanged` updates the microphone indicator, which ties what agents and clients see to the status events the SDK delivers.